Losing a fallback credit is the price of cleaning out a previous model's reasoning by hand in the Claude API. Leaving it in costs nothing for blocks that turn out to be unreadable, because the API discards those free of charge. The rule for thinking blocks that a different model wrote is therefore to send them and let the API drop what the current model can't read.